In a crossword-clue generator written in Python, one code path sends Claude API requests with no key because a relay adds it later, and another bills a guest editor's own key. After upgrading the `anthropic` package to 2.0.0 (API version `2026-10-21`), the relay starts seeing the app's key, and the guest requests carry two keys.

Version 2.0.0 puts the client's key in `Authorization: Bearer <key>`, so overrides on `X-Api-Key` miss it. Both paths should target `Authorization` in `extra_headers`:

```python
# Keep the key off a request
extra_headers={"Authorization": omit}   # was {"X-Api-Key": omit}

# Send another key with one request
extra_headers={"Authorization": f"Bearer {other_key}"}   # was {"X-Api-Key": other_key}
```

One exception applies. Where `X-Api-Key` was omitted so that only an authentication token went out, that code should be deleted, since omitting `Authorization` would remove the token.